A data scientist wants a small personal plugin to attach an extra field to every request Claude Code sends to the model and to send the traffic through a local proxy for debugging. On her organization's setup, both environment changes are refused.

Claude Code's sec-default mod pins the variables that decide where a model request goes and what signs it, which means it refuses a person's plugin that sets or unsets them with `$.env.set`. The pinned group covers the base URLs, the provider switches, the proxy and certificate names and the sign-in's sources. It also covers the two variables merged into the request's body, `CLAUDE_CODE_EXTRA_BODY` and `CLAUDE_CODE_EXTRA_METADATA`. Her extra field and her proxy both fall inside that group. The names are defined in the mod's `hooks/policy/routing-variables.ts`.